**Seeing a plugin's cost before installing it**

Claude Code users can check what a plugin costs ahead of installing it when the plugin comes from the official marketplace. They open `/plugin`, browse the marketplace's plugin list and pick a plugin. The details pane then displays an `Every turn:` line and a `When invoked:` line under the heading **Context cost**. Authors who distribute through their own marketplace should not expect users to see that heading, since those plugins have no such section.